Five separate tools and several hours were once needed to take an Instagram creator through niche research, script writing, cover image generation, chatbot creation and publication, Anthropic's ChatPlace case study reports. The sequence now runs from a single chat thread, after an agent checks live Instagram data for the week's best-performing content in the creator's niche, language and country. That agent is Virale, which ChatPlace built with Claude Code.